No API key is needed, and a paid plan is not a condition either, for connecting Claude to Lusha's business contacts database. A single sign-in is enough, and all Lusha plans are supported, Free among them. Lusha states these access terms for its plugin in the Claude marketplace in one line: "One sign in, no API key, every Lusha plan including Free."